**When the research-agent demo's pdf skill locks a PDF with pypdf, the user password goes before the owner password, correct?**

Correct. The `pdf` skill in the research-agent demo (anthropics/claude-agent-sdk-demos) calls `writer.encrypt("userpassword", "ownerpassword")`, with the user password as the first argument and the owner password as the second. Before that call it copies every page from a `PdfReader` into a `PdfWriter`, and the output file is written only after encryption has been set.

```python
from pypdf import PdfReader, PdfWriter

reader = PdfReader("input.pdf")
writer = PdfWriter()

for page in reader.pages:
    writer.add_page(page)

writer.encrypt("userpassword", "ownerpassword")

with open("encrypted.pdf", "wb") as output:
    writer.write(output)
```